Fine-grained tool streaming has a pair of data handling statuses on Claude Platform, and they are not worded identically:

| Program | Status |
| --- | --- |
| HIPAA | Eligible |
| Zero data retention | Eligible, with restrictions that apply to Covered Models |

The feature itself streams a tool's input to the client as Claude produces it, without the server buffering or validating the JSON first. Only the zero data retention status mentions Covered Models. Both statuses list `/v1/messages` as their applicable endpoint.